While building a chart of how staff use Claude in Slack, a BI analyst converts every empty value to zero so the bars draw cleanly. That shortcut distorts `claude_tag_metrics.active_message_count`, the count of Slack messages that made a user active in Claude Tag. It is returned by the Claude API's List User Activity endpoint, `GET /v1/organizations/analytics/users`, which needs a Claude Enterprise plan and a `read:analytics` API key.

The rules apply in order. If Claude Tag data cannot be read for the request, the field is null. Otherwise, a row filtered by project (a `project_id` filter) reports 0, and any other row reports null when no covered day was measured. Null therefore means unreadable or unmeasured, so the chart should show it as missing. A 0 on a project-filtered row is no evidence that the person was silent in Slack.